The `model` parameter in a Claude API call selects which of Anthropic's model tiers handles the request. Four tiers are currently offered: Claude Fable, Claude Opus, Claude Sonnet and Claude Haiku. Fable provides the highest available capability, Opus is for hard problems, Sonnet is for daily work, and Haiku is for volume. Because `model` is set on each request, a developer can send one call to `claude-haiku-4-5` (Claude Haiku 4.5) and the next to `claude-sonnet-5` (Claude Sonnet 5).